Only on release days does a site reliability engineer need her deployment helpers; the rest of the week she writes unrelated scripts and would rather not carry the extra material around. Claude Code plugins, the bundles of slash commands, subagents, MCP servers, and hooks that install with the `/plugin` command, were designed for this pattern. They toggle on and off as needed. Anthropic's advice is to enable a plugin when its specific capabilities are needed and to disable it when they are not. The stated reason is that disabling unneeded plugins reduces system prompt context and complexity. She can enable the deployment plugin for a release and turn it off afterward.